**Q: What does a Claude Code permission rule look like? I want one that covers every web fetch, not a particular site.**

Claude Code permission rules take one of two forms: `Tool` or `Tool(specifier)`. The specifier in parentheses narrows the rule to certain uses. Leave the parentheses off, and the bare tool name matches all uses of that tool. For your case the rule is simply `WebFetch`, which matches all web fetch requests. In the same way, `Bash` matches all Bash commands and `Read` matches all `Read` tool calls.

```json
{
  "permissions": {
    "allow": ["WebFetch"]
  }
}
```

That example places the rule in the allow list, so fetches go ahead without manual approval unless a deny or ask rule also matches, since those are evaluated first.